Web search plus web fetch is the Claude Platform pairing for answers that sit in long-form content. Documentation pages, articles and specifications hold more than a search snippet, the short excerpt that accompanies a search result, can fully capture. After web search points to a promising URL, web fetch pulls in the entire page. With the complete text available, Claude can cite specific passages from it.